A platform engineer reaches Vertex through a company gateway that sits in front of the provider, and wants Claude Code tasks running unattended to take that route too.

Claude Code can forward such a gateway to a background session, a conversation without an attached terminal that is managed in agent view (a research preview). The dispatching shell must select the provider and export its gateway endpoint with its auth-bypass flag:

```bash
export CLAUDE_CODE_USE_VERTEX=1
export ANTHROPIC_VERTEX_BASE_URL="<your-gateway-endpoint>"
export CLAUDE_CODE_SKIP_VERTEX_AUTH=1
claude agents
```

The endpoint and flag travel together with `ANTHROPIC_CUSTOM_HEADERS`, under the conditions that govern a shell-exported `ANTHROPIC_BASE_URL`. The supervisor, which restarts session processes, must have started from a shell exporting the same gateway. The engineer must also background their own session, or dispatch, wake, or `claude respawn` a session in the current directory. The forwarded values apply to the running process only and are never written to disk.